**`sandbox_path` and `agent_toolset_20260401` in a Bedrock session**

`sandbox_path` and `agent_toolset_20260401` are the `type` values of the skill entry and the tools entry in Anthropic's example Managed Agents session on Amazon Bedrock, as returned by the Claude API's beta Archive Session endpoint. The skill entry gives a `path`. The toolset entry has a `default_config` that is enabled and uses an `always_ask` permission policy. Both arrays sit inside `agent`:

```json
"skills": [
  {
    "path": "/opt/company-skills",
    "type": "sandbox_path"
  }
],
"tools": [
  {
    "configs": [],
    "default_config": {
      "enabled": true,
      "permission_policy": {
        "type": "always_ask"
      }
    },
    "type": "agent_toolset_20260401"
  }
]
```